A retailer routes all of its model traffic through an in-house gateway that accepts its own token. The developer building an inventory-forecasting agent wants the agent's model calls to take the same route, and asks whether a key from Anthropic is the only thing that will work.

Self-hosted Claude Managed Agents fits, because you run the service yourself and choose the inference provider, meaning the place where model calls go. The default is the Claude API. The other choices are Amazon Bedrock, Claude Models on Google Cloud (Google managed), Microsoft Foundry, and your own model gateway.

The server authenticates those calls with the inference credential, which can take several forms. Examples are a Claude API key, your cloud provider's credential, or the token that your model gateway accepts. The retailer gives its server the gateway token. Applications and workers don't need a copy.